**Decision guide: picking a skill by the stage of the work**

The listing for SEO Toolkit & AI Visibility - Automations.app, a plugin in the Claude marketplace on claude.com, claims 120 SEO, AEO and GEO skills. It groups their subject matter as search measurement, technical SEO, content and AI visibility. Three of the skills line up with three different moments in a project, and the descriptions below follow the listing.

**Is the work still being planned for a client?** The match is `agency-data-scope-register`. This skill plans search analysis for a client, with owner permissions verified and datasets kept separate. It needs the sources that the client has approved, the exact properties, the user roles, the purpose of use and the retention rules.

**Is there a draft page whose value is in question?** That case belongs to `ai-content-evidence-worthiness`, which evaluates whether a page adds unique, verifiable information that helps both AI and human search. Four inputs go in: the page draft, primary sources, original data and the audience task.

**Has an AI answer with citations already been observed?** Here `ai-citation-evidence-scoring` applies. It evaluates whether the citations in an observed AI answer support the claims actually made. Its inputs are dated screenshots or transcripts of the answer and the public sources that were referenced.

The material in hand offers a second way to choose. Roles and retention rules point to the scope register. A draft with original data points to the evidence-worthiness check. A dated transcript with its referenced public sources points to citation scoring.